A team running a customer-support chatbot on the Claude API replays a batch of captured requests to see whether Claude's earlier reasoning survives between turns. The run shows zero dropped blocks, and someone is ready to close the ticket.

That zero may mean nothing. Preserved thinking checks `thinking` blocks that a request sends back from earlier turns, confirming that the conversation before each block is unchanged. If no block was sent back, nothing was tested. Three things produce that empty result: the first request of any conversation replays nothing, short turns may come back without a thinking block, and a harness that strips thinking leaves the check nothing to examine.

On every run, the team should read the number of replayed thinking blocks first and the drop count second. A drop count is informative only when the sample actually replayed thinking.